**Teacher, Manager, Student: Comparing Uses of the Kahoot! Plugin for Claude**

The Claude marketplace listing for the Kahoot! plugin, which creates quiz-style activities called kahoots, gives three example users. It also suggests five onboarding prompts (sample first requests) and carries ten category tags. The listing presents these as separate lists, so the pairings below are matches by theme.

**The student.** In the listing's example, a student creates personalized flashcards. The closest prompt is "Turn my study notes into a kahoot I can practice with", and the related tags are Study Tools and Test Prep.

**The manager.** A manager is pictured running zero-prep icebreakers, which corresponds to the prompt "Create an icebreaker game for a team meeting". Two further prompts also concern the workplace: "Create a quick knowledge check for my team" and "Build an onboarding kahoot for new employees". Team Meeting and Employee Training are the matching tags.

**The teacher.** The listing describes a teacher designing formative assessments, and the tags Formative Assessment and Education fit that case. None of the five prompts mentions a class. The remaining one, "Make a 10-question game from this article", names no audience at all.

**Tags without a specific user.** Quiz Maker, Interactive Quiz, Engagement and Trivia complete the set of ten.

**What the three share.** A single list of five tools is given for the plugin: `create_or_update_kahoot`, `get_kahoot`, `get_kahoot_editor_url`, `get_workspaces` and `preview_kahoot`. The examples differ in purpose, while the tool list is not divided by type of user.